**Our API gateway drops headers it doesn't recognize, beta ones included. Does that rule out Claude's bash tool, and which models could we use it with?**

You're fine. The current version of the bash tool, `bash_20250124`, works without any `anthropic-beta` header, so a plain Messages request on the Claude API is enough. Model coverage starts at Claude Sonnet 3.7, which has been retired, and includes every model after it, so all current Claude models accept the tool. In the Python SDK:

```python
client = anthropic.Anthropic()

response = client.messages.create(
    model="claude-opus-5-6",
    max_tokens=1024,
    tools=[{"type": "bash_20250124", "name": "bash"}],
    messages=[
        {"role": "user", "content": "Show me the size of each file in this folder."}
    ],
)
```

Only the earlier `bash_20241022` version depends on a beta header.